A sports league's scheduling assistant asks Claude for fixtures in a fixed JSON schema, and now and then a turn yields nothing usable. The developer wants to know how to spot this and whether the server kept that turn. The conversation runs on a message thread, the beta Messages API feature that holds history server-side (header `message-threads-2026-08-12`).

Output that never matches its schema is reported in one of two ways: the response has `stop_reason: "schema_enforcement_failed"`, or, on a stream, an `error` event arrives. Handle whichever applies to how you call the API.

On a message thread, the API might not store such a response, so don't assume its `id` can be continued. The SDK's thread helper, on the other hand, can keep the response, which means the helper and the server may disagree about it. In your own loop, drop the response from your history and start a new thread without it.